# Who writes what: the application and the API in browser results

With Claude's browser use tool (`browser_toolset_20260801`), your application supplies facts in a `browser_state` block and the API turns them into prose. Several mistakes come from doing the API's half by hand.

| Task | Application | API |
| --- | --- | --- |
| Record a download | Adds an entry to `state_changes` on the result of the call during which the event happened | Renders one line per entry |
| Describe open tabs | Sends the `tabs` inventory | Appends the Tab Context footer to the result's text |
| Avoid repeats | Can send the block often | Skips tab state identical to what it already rendered |
| Clean a download `url` | Strips unwanted query parameters and sanitizes | No part |
| Quote and escape `url`, `path`, `error` | Sends unescaped values | Adds double quotes, escapes quotes and backslashes |

A click or navigation that starts a download therefore needs no sentence of explanation in your text. Likewise the footer, which gives Claude current tab state without a `list_tabs` call, must not be typed into your result. It is generated when a result has both text and the block, and it follows a blank line.

URL cleaning stays with you because the value comes from the remote server and, once redirects are followed, frequently includes signed credentials in its query string. Clean it before it reaches Claude's context or becomes part of a filesystem path.

The API also controls layout. Your text comes first, then a blank line and the download lines in the order of the entries, then any footer. The two generated parts have different reach: download lines are written for every kind of member result, `zoom` and tab-management results among them, whereas a `zoom` result never gets a footer.